A technology reporter is writing about companies that let non-programmers make apps. For one profile she needs the chief executive's own words on what the company has achieved and where it is heading.

Anthropic's case study of Lazy AI, a platform that uses Claude for code generation, has both from Peter Szalontay, Co-Founder & CEO. On achievement, he claimed: “Today, we’ve made it possible for anyone to create and deploy full stack web applications.” A full-stack application includes both the part users see and the server side. On direction, he said: “We’re leading the way towards more creative coding experiences, more powerful LLM abilities and community features that make building software fun for all.” LLM stands for large language model. Both statements are Szalontay's claims about his own company, so the reporter attributes them to him by name.